A museum audio-guide team writes exhibit scripts through Claude Models on Google Cloud (Anthropic managed). The developer hoped to flip one workspace switch so every call would run in the US.

Data residency works differently on this platform: neither workspace geo (where data is stored) nor the workspace's inference geo settings (where inference runs) can be configured. The feature is available through the Messages API, so the choice goes on each request:

```json
"inference_geo": "us"
```

Supported models on Claude Models on Google Cloud (Anthropic managed) are Claude Fable 5.2, 5.1 and 5; Claude Mythos 5.2, 5.1 and 5; Claude Opus 5.6, 5.5, 5, 4.8, 4.7 and 4.6; Claude Sonnet 5.6, 5.5, 5 and 4.6; and Claude Haiku 5.5. Every workspace there uses `"us"` as its workspace geo, and US-only inference costs 1.1x the standard rate.